When an integration adds reservations to a Zoom Events session, the OAuth scope involved is `zoom_events:write:session_reservations`. Removing reservations uses `zoom_events:delete:session_reservations`, and viewing them uses `zoom_events:read:list_session_reservations`, the only one of the three with a `list_` prefix on the resource. An `:admin` form exists for all three, such as `zoom_events:write:session_reservations:admin`. These session reservation endpoints sit in the Sessions group of the Granular OAuth Scopes reference in the Zoom plugin, which is partner-built and published in Anthropic's knowledge-work-plugins repository.